A founder preparing to meet private equity buyers wants to see how they might judge whether her sales spending pays off. The unit-economics skill in the private-equity plugin of Anthropic's anthropics/financial-services repository defines three measures. CAC (Customer Acquisition Cost) is total sales and marketing spend divided by new customers acquired. LTV (Lifetime Value) is (ARPU × Gross Margin) / Churn Rate, where ARPU is average revenue per user. The CAC payback period is the number of months needed to recover acquisition cost.

Dividing LTV by CAC gives the LTV:CAC ratio, and the skill targets above 3x for healthy businesses. It calls for blended company-wide figures and also a breakdown by customer segment: enterprise, SMB (small and medium-sized business) and mid-market. Her large and small accounts are therefore each measured on their own.